**Q: How will I know exactly what I'm agreeing to before an outreach sequence goes out? I'm new to Anthropic's Small Business plugin.**

Look at the final block of the draft. The output template of the plugin's outreach-composer skill closes with a part titled "Before this sends":

```
### Before this sends

<count> messages to <recipient(s)>, from <account>, over <n> days.
<Any contact-confidence warnings.>

Want changes, or should I queue it?
```

It states how many messages there are, who receives them, which account sends them, and how many days the sequence covers. Any contact-confidence warnings come next, such as a note that an address was inferred rather than verified. The draft then ends on the question "Want changes, or should I queue it?", which leaves the decision with you.